**Is my Console key rotation finished?**

**Q:** We manage our organization at platform.claude.com. I created a new admin key, updated the CI secret, and the workspace-management job passed. Can I close the ticket?

**A:** One step remains. For a Claude Console organization, replacing a Console Admin API key ends with deleting the old key. Open the **Admin keys** page in the Claude Console (https://platform.claude.com/keys/admin-keys) and delete it there.

Make sure you're on **Admin keys** rather than **API keys**. The **API keys** page lists Developer API keys, which call Claude through APIs such as Messages. Since your job's calls have already succeeded with the new key, you can delete the old one and then close the ticket.